The ToolUniverse plugin carries the developer tier "Verified" on its Claude marketplace listing at claude.com. In the marketplace, that tier has a specific meaning: verified plugins come from developers whose identity Anthropic has verified. The label concerns who built the plugin, and in ToolUniverse's case it shows that Anthropic has confirmed the identity of the plugin's developer.